A team handing a large job to Claude in a thread gets to shape the approach early, because Claude presents its plan at the outset. Changes can be made at that point, and people can still redirect the work once it is underway. This plan-first behavior is how Claude Tag handles bigger tasks.